**One bad session, and I want this agent stopped now. Must I wait for the threshold?**

*Risk detection flagged our deploy agent once on self-hosted Claude Managed Agents. As far as I know, only automatic pause can stop it.*

You can pause a flagged agent yourself. Automatic pause is the option in which the server pauses an agent after a check finds three or more high-risk sessions in 24 hours, and it is only one of the ways to stop an agent that risk detection has flagged.

Consider what the agent is doing at the moment you act, because a pause stops the agent's running sessions. Reading the finding first is sensible too: it includes the evidence, and Claude can flag a session by mistake.